**Can a single Claude request grab text from a web page and drop it into a desktop editor? I'm new to this and was planning two scripts with a file in between.**

One request is enough. With the beta browser and computer toolsets in the Python or TypeScript SDK, you give the tool runner (the SDK's agent loop) both instances. Here `MyBrowser` and `MyDesktop` are your driver classes. The browser gets your URL policy, and the desktop gets a `confirm` callable that approves or refuses each call.

```python
with (
    MyBrowser(backend, url_policy=url_policy) as browser,
    MyDesktop(display, confirm=confirm) as desktop,
):
    runner = client.beta.messages.tool_runner(
        model="claude-opus-5-6",
        max_tokens=1024,
        tools=[browser, desktop],
        messages=[
            {
                "role": "user",
                "content": "Copy the heading on example.com into the open text editor.",
            }
        ],
        stream=True,
        run_tools_eagerly=True,
    )
    for stream in runner:
        print(stream.get_final_message())
```

TypeScript passes the pair as `tools: [browser, desktop]`.